An AI governance counsel at a publishing house is asked during setup to share her company's policy, an old assessment and some supplier contracts. Before digging them out, she wants to know what each will be used for.

In the ai-governance-legal plugin from Anthropic's claude-for-legal repository, these are called seed documents, and the cold-start-interview skill collects them because each one feeds another skill. The AI policy feeds drift detection in /policy-monitor, the skill that spots when actual practice has moved ahead of the written policy. The prior impact assessment becomes the template for /aia-generation, the skill that produces AI impact assessments, so new ones follow her structure. The vendor agreements become the starting playbook for /vendor-ai-review, the skill that reviews vendor AI contracts. Sharing what exists lets those three skills work from her company's real positions and format.